A plumbing business owner holds two applications. One is a tidy two-page resume from a well-known company, and the other is a one-page list from a small shop. He feels drawn to the first and asks whether that instinct is sound.

The hiring-screener skill in Anthropic's small-business plugin calls this trap the "prestige proxy." It holds that school name, resume polish and job-title inflation all track money and schooling far more than they track competence in the work. It adds that in the trades particularly, "the best candidate frequently has the worst-looking document."

Ranking the polished resume above the short list without comparing what each person actually did is the skill's own example of bad handling. Its remedy is to compare the work each applicant describes against the criteria for the role.